A skill from a third-party Directory connector added on claude.ai may be unavailable in Claude Code because its version is still being checked or has failed the check. Anthropic holds each version until scanning completes and blocks any version that does not pass. That check is the security scanning for MCP skills. It is skipped in certain organizations, among them those using zero data retention or customer-managed encryption keys, where connector skills load unscanned once an Owner enables **Skills over MCP**.